# Sessions and their sub-resources in the Go SDK for Managed Agents

In the Go SDK, the beta Claude Managed Agents API is reached through `client.Beta`, the counterpart of `client.beta` in Python and TypeScript. Go capitalizes its names and renames two common verbs: `create` becomes `New` and `retrieve` becomes `Get`. Sessions show this convention and also its exceptions.

The session resource has six methods: `Sessions.New`, `Get`, `Update`, `List`, `Delete` and `Archive`. The same six exist on `Environments`, `Vaults` and `MemoryStores`, so any of these four can be either deleted or archived.

Three sub-resources sit below `Sessions`, and each has its own method set.

**Events.** `Sessions.Events` provides `List`, `Send` and `StreamEvents`. Python and TypeScript call the last one `sessions.events.stream`, so capitalizing it gives `Stream`, which is the wrong name. The Go method is `StreamEvents`.

**Threads.** `Sessions.Threads` provides `List`, `Get` and `Archive`. A thread has no `Delete`, although the session that contains it does. Threads have an event collection of their own, `Sessions.Threads.Events`, with `List` and `StreamEvents`. `Send` appears only on the session-level events.

**Resources.** `Sessions.Resources` provides `Add`, `Get`, `Update`, `List` and `Delete`. The first method is `Add` and not `New`, because Python and TypeScript name it `sessions.resources.add` and not `create`. Removal runs the opposite way from threads: a session resource can be deleted but not archived.

| Go path under `client.Beta` | `Delete` | `Archive` | Streaming method |
| --- | --- | --- | --- |
| `Sessions` | yes | yes | none |
| `Sessions.Events` | no | no | `StreamEvents` |
| `Sessions.Threads` | no | yes | none |
| `Sessions.Threads.Events` | no | no | `StreamEvents` |
| `Sessions.Resources` | yes | no | none |